An open restriction or ban on a user profile is one reason a Claude request may be refused. A user profile represents one of your end customers, and a request is attributed to it by carrying its ID. Claude Models on Google Cloud (Google managed) and Amazon Bedrock can both refuse requests for a profile in that state. This cause is separate from a malformed ID, which those platforms reject with a `400` (on Bedrock, for requests that can carry an ID).